Every S3 action on an Enterprise Frontier Safeguards (EFS) customer-held bucket, or on an object in it, is refused in three situations. One is a connection without TLS, where `aws:SecureTransport` is `"false"`. Another is an `anthropic-efs-*` role that is not `anthropic-efs-${RoleDigest}-*` in the bucket's AWS account, RoleDigest being the 20 characters specific to the stack. The last is a caller that fits `role/*/anthropic-efs-*`. Customers avoid the second and third by leaving `anthropic-efs-` out of the names and paths of their own roles, the deploying role included. In order, the bucket policy statements are `RequireTls`, `OnlyThisStacksAnthropicRoles` and `NoAnthropicRoleUnderAPath`.